**Q: Where are the admin controls for people sharing Claude Cowork skills and plugins with coworkers? I can't tell who's allowed to.**

Look for two org-level switches, "Skill sharing" and "Share with groups". They are on the same page as the Publishing setting, which governs submissions to your organization's library. Searching Organization settings for "Publishing" leads you there. "Share with groups" is off by default.

If your organization uses custom roles, those roles decide who can share skills and plugins. When one person can't share, check both the org-level switches and that person's custom role. Keep in mind that a custom role takes effect only for users whose role is set to Custom.